**Q: `thinking_mismatch_allowed` sounds harmless. It means the block passed, right?**

No, the block failed. In the Claude API's `input_transformations` response field (sent with the `thinking-binding-controls-2026-08-01` beta header), this type marks a thinking block that failed the preserved-thinking prefix check, meaning earlier history changed, on a request that got no error. The block reached the model unchanged and was billed. Its `reason` is always `prefix_binding_mismatch`:

```json
{"type": "thinking_mismatch_allowed", "path": "messages.7.content.0", "reason": "prefix_binding_mismatch"}
```

This is possible, for example, on Claude Fable 5.1 when `thinking.block_binding.prefix_mismatch_behavior` is unset. Every thinking block after the edit gets its own entry, so one early edit can produce many of them.